Tearing down an MCP tunnel on Claude Platform (research preview) decommissions the tunnel and removes all stored credentials. It takes three steps, in order. First, stop the tunnel stack, whether it runs on Helm or Docker Compose. Second, archive the tunnel from the **MCP tunnels** list in the Claude Console. Third, remove the stored credentials.